Linking a project and turning on a tier in Anthropic's Verification Portal aren't enough on one Google product, because data sharing has to be set up as well. For each model and location in use, an approved security team sets `dataSharingEnabledProvider` to `ANTHROPIC` through Google's `setPublisherModelConfig` API, and it accepts the Advanced AI Safety Addendum on the Claude model in Model Garden. All of this is repeated per project. This is how Cyber Verification Program (CVP) access is turned on in Google Cloud Agent Platform.